Priyanka builds firmware for a small company that makes irrigation controllers, and she uses Claude Code for much of that work. Her team already talks in Telegram all day. She wonders whether her coding tool can be linked to that messaging app, and whether the link would come with some way to control who gets through.

The Claude plugin marketplace lists a plugin named Telegram that covers both points. It is a Telegram channel for Claude Code, described in its listing as a "messaging bridge with built-in access control." The bridge is the part that connects Telegram messaging with Claude Code. Access control, meaning the rules about who may use the bridge, comes as part of the plugin.

Priyanka can find the listing at https://claude.com/marketplace/plugins/telegram, which includes a link to view the plugin's source.